One Messages API request in playground is enough to test whether Claude API spans reach your observability platform, provided you select a workspace that the destination covers. A request from your application or a Managed Agents session in that workspace serves equally well. The result shows up on the Claude Console's OpenTelemetry settings page, possibly after about a minute. Success reads **Healthy**, while **Failing** exposes the last error on hover; both appear in the **Delivery** column.